`system`, `tools` and the earlier entries in `messages` are the parts of a Messages API request that should stay the same from one request to the next in a Claude Haiku 5.5 conversation. The rule applies to applications that send thinking blocks, the content blocks holding the model's reasoning, back to the model. Such code adds new turns at the end and leaves what came before untouched.